**I passed `--limit 10` to an `ant` list command and got far more than ten results. Isn't `--limit` supposed to cap the output?**

It isn't. In the Anthropic CLI (`ant`), `--limit` only sets the server page size. List endpoints auto-paginate, so `ant` goes on fetching further pages and the total can exceed that number. The flag that caps the total results returned is `--max-items`:

```sh
ant beta:agents list --max-items 10 --format json
```

The `--format json` in that command has a purpose. At a terminal with no `--format`, list commands open the interactive `explore` interface, which ignores `--max-items` on lists. Think of `--limit` as results per page and `--max-items` as results overall.